`references/resource-examples.md` is a reference file in the `fhir-developer` skill of Anthropic's Claude for Healthcare plugin, which is kept in the GitHub repository anthropics/healthcare. The file gives complete sample JSON for eight common FHIR R4 resources: Patient, Observation (vital signs), Encounter, Condition, MedicationRequest, Medication, OperationOutcome and CapabilityStatement. The plugin that contains it is experimental. It is provided as-is for evaluation against test/sandbox systems and is not validated for clinical use.